The office manager at an architecture firm hunts through a specification checker's settings for what the tool has cost this month and for a way to limit or disconnect it. The developer wonders what to point her to.

With Linked billing, the beta Claude Platform feature in which a customer's Claude organization pays for an app's usage, these controls are on Anthropic's pages rather than in the app. A member with the Admin or Billing role opens the Linked platforms page of the Claude Console at https://platform.claude.com/keys/linked-platforms. There she can see what the app has cost this month. To limit monthly spending, she clicks the app, then **Set spend cap** or **Edit spend cap**. To disconnect it, she clicks the app, then **Unlink**, and confirms in the dialog box.